Diego is making a planner for outdoor photographers. His weather function is useless unless it is told which place to check, and he wants Claude to understand that the place name must always be supplied as text.

He can express this in the `input_schema` of a Claude tool specification, the JSON Schema portion that describes a function's arguments. For a `get_weather` tool, the `input_schema` is an object with one required string property called "location":

```python
"input_schema": {
    "type": "object",
    "properties": {
        "location": {
            "type": "string",
            "description": "The place to get the weather for."
        }
    },
    "required": ["location"]
}
```

The `"type": "string"` line marks the value as text, and listing "location" under `"required"` marks it as mandatory. Diego completes the specification by adding `name` set to "get_weather" and a `description` of what the tool does and when to use it.